**Q: My Claude agent calls five functions in a row, and each one is its own trip through my loop. Can the whole sequence happen in one go?**

Yes, with programmatic tool calling on Claude Platform. Ordinarily each call is a roundtrip: Claude emits a `tool_use` block requesting a tool, and a `tool_result` block comes back with the output. Five calls in sequence make five such roundtrips.

Programmatic tool calling folds the sequence into one block of code. Claude is the author of that script, and Anthropic's code execution sandbox is what runs it. In your case, Claude would produce a single script that invokes all five functions from inside the sandbox, replacing the five separate `tool_use`/`tool_result` exchanges.